**Capping spend when chat and Cowork merge**

A finance lead at a logistics company hears that IT plans to let staff chat with Claude and hand it file work in one conversation. She drafts a memo asking for a new budget process, assuming that a different pricing model is coming.

The change she heard about is the new unified Claude experience, available on Enterprise plans and shown in admin settings as Chat and Cowork unified. It brings chat and Cowork together: a conversation starts as a chat and continues in a cloud sandbox when a task needs to run code or work with files.

Her memo is unnecessary. Pricing stays usage-based, and the spend controls the organization has today apply. Spend limits can be set at three levels: the organization, a group, and an individual member. She can cap the company overall, a department's group, or a single heavy user.